The Anthropic Java SDK does not accept a token provider, the mechanism through which the other SDK languages fetch a JWT-SVID (signed SPIFFE identity token) from the SPIFFE Workload API. A Java workload using Workload Identity Federation with the Claude API therefore supplies the token through a file. The spiffe-helper sidecar can write and refresh that file, and `ANTHROPIC_IDENTITY_TOKEN_FILE` tells the SDK its path.